`stream.Next()` and `stream.Current()` drive the loop that reads Claude Message Batches API results in the Anthropic Go SDK. The stream comes from `client.Messages.Batches.ResultsStreaming`, which takes the batch ID and an `anthropic.MessageBatchResultsParams{}`. `Next` is the loop condition and `Current` returns the result for that pass. Two more calls complete the pattern: `defer stream.Close()` before the loop and a check of `stream.Err()` after it.

```go
stream := client.Messages.Batches.ResultsStreaming(ctx, batch.ID, anthropic.MessageBatchResultsParams{})
defer stream.Close()
for stream.Next() {
    result := stream.Current()
    fmt.Println(result.CustomID)
}
if err := stream.Err(); err != nil {
    log.Fatal(err)
}
```